**Office Agent skill usage in the Get Skill Usage endpoint**

The Claude API's Get Skill Usage endpoint, `GET /v1/organizations/analytics/skills`, reports per-skill usage for an organization. It is available on Claude Enterprise plans and needs an API key with the `read:analytics` scope. Each row in the `data` array has an `office_metrics` object, which holds Office Agent activity for one skill on a given day. The object has four entries, one per Office product: `excel`, `outlook`, `powerpoint` and `word`.

All four entries share one shape. Each carries `distinct_session_skill_used_count`, the number of distinct Office Agent sessions in which the skill was used. In date-range mode (a request with `starting_date` rather than a single `date`), the count is approximate, with a typical error under 2%. On aggregated rows where a distinct count cannot be computed, the value is null.

The word "used" has a narrow meaning here. A skill counts only when it is explicitly activated: the model invokes it, or the user invokes it through the skill's slash command, and its instructions are read into context as part of that activation. A skill that is merely installed or listed as available adds nothing to the count. The same exclusion covers skill content that reaches the context without an activation, whether it was preloaded, injected by a hook or read as a plain file.

Grouping with `group_by[]=product` adds a `product` field to each row, and the field is absent from any request that does not group that way. Its values are the canonical Cost & Usage product names: `chat`, `claude_code`, `cowork`, `office_agent` and `chat_cowork_unified`. Excel, Outlook, PowerPoint and Word have no `product` values of their own. They all fall under `office_agent`, and that row's per-surface breakdown is found in its `office_metrics`.